Reviewers on an open-source project keep asking Farid to reword his commit messages, because the maintainers follow a house style that he never quite remembers. Before each commit he scrolls through old history and imitates whatever he finds.

Claude Code can take over this chore. It can run `git` on the user's behalf, with approval, and it matches the commit conventions that already exist in the repository. Once his edits are finished, Farid types this into the Claude Code prompt:

```
Stage my changes and write a commit message that follows our existing style.
```

With his approval, Claude stages the changes and writes a message in the form the project already uses. Farid does not have to spell out the convention, since the repository's existing commits supply the pattern that Claude follows.